**What ownership and modes for the Claude Desktop org plugins dir on Linux?**

For Claude Desktop on 3P 18.35363.0 or later, `root` should own `/etc/claude-desktop/org-plugins/` (the system-wide folder organization plugins load from), everything in it, and the parent `/etc/claude-desktop` folder. Group and others get read access but no write access. In practice that means mode `755` for folders and for any programs and scripts a plugin runs, and `644` for all other files.

This command creates both folders:

```bash
sudo install -d -m 755 /etc/claude-desktop /etc/claude-desktop/org-plugins
```

The restriction exists because Claude Desktop treats the directory as admin-provisioned, so only administrators should be able to change it.